**"cannot modify" on a read-only Fusion call**

A read-only call that fails with "cannot modify," or a write that produces unrequested geometry, points to a problem no script can repair. In that situation the Claude for Manufacturing plugin's CAD adapter reference directs Claude to halt and have the user restart Fusion. The cause it gives is the Fusion add-in retaining a previous script and attaching it to each subsequent call, which continues until the restart.